An operations analyst pipes each day's server log into Claude Code for a summary. After a noisy outage the log grew to about 40MB, and the command stopped with an error and no summary.

She hit the input limit of `claude -p`, Claude Code's non-interactive mode. Standard input piped into it is capped at 10MB. When the piped data exceeds the cap, Claude Code exits with a clear error and a non-zero status, so a calling script can detect the failure.

For larger inputs, write the content to a file and reference the file path in the prompt, with no pipe:

```bash
claude -p "Summarize the errors in server.log" --allowedTools "Read"
```

Here `--allowedTools` auto-approves the Read tool. Logs under 10MB can still be piped in as before.